Volunteer coordinators at a food bank edit shift rosters through a chat app. Swapping one name for another worked, but "add a Saturday shift under Friday" hit an unhandled command. The developer had coded for only one kind of change.

The text editor tool on the Claude API (`text_editor_20250728`, named `str_replace_based_edit_tool`) gives Claude more than one way to modify an existing file. The `str_replace` command swaps old text for new text, which suits the name change; the old text must match exactly, whitespace and indentation included. The `insert` command adds text at a specific line number, which suits the extra shift.

After examining the file or directory with `view`, a model such as `claude-opus-5-6` might use either command. Because the tool is client-side, the roster app checks the `command` value in each `tool_use` content block, handles both, and returns the result to Claude.